A required tag on chats and sessions in Claude Enterprise is a prompt for a value, not a block, so some work can still go untagged. That includes work in Claude Mobile, Claude for Office, Claude in Chrome, voice mode, incognito chats, the Claude API, Remote Control, background sessions, Cowork scheduled tasks, and earlier versions of Claude Code. A tag here is a spend-reporting category such as `cost_code`.